`/claude-api upgrade python` is a command that covers moving existing `httpx`-era code to version 1.0 of the `anthropic` Python SDK for the Claude API. The same subject is covered in writing by the v1 migration guide, kept in the `anthropics/anthropic-sdk-python` repository on GitHub. Such code needs attention because the SDK has been built on `httpx2` since 1.0.

```text
/claude-api upgrade python
```